**Update External Storage (Claude API, beta)**

Update External Storage is the Claude API's beta endpoint for changing the name of External Storage, a bucket registered from the organization's own cloud account. It uses the POST method on the path of the individual storage:

```
POST /v1/organizations/external_storage/{external_storage_id}
```

The call can rename the storage or clear its name. It works in any status, so storage that is pending configuration, available, active or draining can all be updated.